**Do I need refresh logic for an Enterprise Admin API key?**

**Q:** I'm used to short-lived OAuth tokens. My script manages members in our Claude Enterprise organization through the Admin API. How often should it refresh the key it was given?

**A:** It doesn't need to refresh anything. An Enterprise Admin API key, the credential that a program uses to manage a Claude Enterprise organization, doesn't expire. The short-lived credential you may be thinking of is the token with the `org:admin` scope, which is an option for Claude Console organizations.

When you want a different key, replace it yourself. Create a new key, point your script at it and check that its calls succeed, and then delete the old key.